`terraform plan -generate-config-out=generated.tf` writes the resource block for something you are importing into the Anthropic Terraform provider. It works from an `import` block you add first, using the import ID shown on the resource's Terraform Registry reference page:

```hcl
import {
  to = anthropic_workspace.research
  id = "wrkspc_01AbCdEf23GhIj"
}
```

```bash
terraform plan -generate-config-out=generated.tf
```

The output lacks some values, so fill them in within `generated.tf`. Check the result with `terraform plan`, and complete the import with `terraform apply`.